Every bedtime story from a children's reading app opens with "Once upon a time." The developer guarantees it by writing those four words himself as the final assistant message in the request, so that Claude carries on from there. He plans to move the app to a Claude 4.6 model and expects the trick to travel with it.

It will not. Supplying the start of the last assistant turn is called prefilling, and prefilled responses on that turn are no longer supported in the Claude API starting with Claude 4.6 models and Claude Mythos Preview. The app needs another way to steer the reply before it migrates.

General migration advice points in a useful direction: describe exactly what the output should contain. He can drop the partial assistant message and state the required opening words in the prompt.